# Decision guide: single query engine or SubQuestionQueryEngine?

The Claude Cookbook recipe "SubQuestionQueryEngine" (published March 1, 2024) uses two kinds of LlamaIndex engine in Python, with Claude Opus 5.5 (`claude-opus-5-5`) configured as the LLM. Which one fits depends on how many documents the question touches.

**One document holds the answer.** Query that document's own engine. The recipe builds one `VectorStoreIndex` per 10-K filing, from the first 100 pages only, and derives an engine from each index:

```python
lyft_index = VectorStoreIndex.from_documents(lyft_docs[:100])
lyft_engine = lyft_index.as_query_engine(similarity_top_k=5)
```

A question about Lyft's 2021 revenue goes straight to `lyft_engine`.

**The answer spans several documents.** Use `SubQuestionQueryEngine`, which breaks a complex query into simpler sub-questions and generates answers from them. For "Compare revenue growth of Uber and Lyft from 2020 to 2021", the recipe's run produced 4 sub-questions. Two went to the `uber_10k` tool for Uber's 2020 and 2021 revenue, and two went to the `lyft_10k` tool for Lyft's. Those tool names label the per-filing query engines, and every sub-question was answered separately.

**What decomposition costs in requests.** A single query to the sub-question engine triggers several Claude API calls. The log for the revenue comparison listed six POST requests to `https://api.anthropic.com/v1/messages`:

| Stage in the log | Requests |
|---|---|
| Before the sub-questions appeared | 1 |
| One for each sub-answer | 4 |
| At the end | 1 |

By contrast, the recipe's direct revenue question to `lyft_engine` logged one such request.